Starting a build or an accuracy check may bring helper agents into a user's session, and the user is told before that happens. Atlan makes this statement in its Claude marketplace listing for a plugin that builds an agent to answer data questions. The plugin that announces its helper agents ahead of time is Analytics Agent.